**Mid-conversation tool changes: model list by family**

Mid-conversation tool changes (beta) lets a Claude API application add and remove tools between turns. Support by family is as follows:

- Opus: Claude Opus 4.8, Claude Opus 5, Claude Opus 5.5, Claude Opus 5.6
- Fable: Claude Fable 5, Claude Fable 5.1, Claude Fable 5.2
- Mythos: Claude Mythos 5, Claude Mythos 5.1, Claude Mythos 5.2
- Sonnet: Claude Sonnet 5.5, Claude Sonnet 5.6
- Haiku: Claude Haiku 5.5

Claude Sonnet 5 does not support the feature.